**The sentinel pattern and literal values in MCP Streamable HTTP**

The sentinel pattern is a header value that starts with `=?base64?` and ends with `?=`, the markers that signal Base64 encoding in the Model Context Protocol (MCP) Streamable HTTP transport. In protocol version 2026-07-28, clients MUST also Base64-encode any plain-ASCII value that itself matches this pattern, in order to avoid ambiguity. The original value `"=?base64?literal?="` is therefore sent as:

```text
Mcp-Param-Val: =?base64?PT9iYXNlNjQ/bGl0ZXJhbD89?=
```